Pairing Claude Sonnet 5.6 with Claude Opus 4.8 as its advisor ends in a 400 error, and so does pairing it with Claude Sonnet 5.5. Swap in a permitted model: Claude Opus 5, 5.5 or 5.6, Claude Fable 5, 5.1 or 5.2, Claude Mythos 5, 5.1 or 5.2, or Claude Sonnet 5.6. Whichever you choose for the beta advisor tool, the advice is encrypted and unreadable to your application, and it arrives in a block of type `advisor_redacted_result`.